**Q: We revise our protocols a lot. Where does the template in the anthropics/healthcare clinical-trial-protocol skill want us to record what changed since the last version, and what goes in that record?**

`FDA-Clinical-Protocol-Template.md` puts a table headed "Summary of Changes from Previous Version" on the title page, after the version number and date. It has three columns:

```
| Affected Section(s) | Summary of Revisions Made | Rationale |
|---|---|---|
| | | |
| | | |
```

The first column identifies which parts of the protocol were affected, the second summarizes the revisions made, and the third gives the rationale for them. The template supplies the table with empty rows to fill in, and the table of contents follows it.